**From draft to returned bid: the sequence in the supplier-quote-request skill**

The Claude for Manufacturing plugin includes a supplier-quote-request skill whose bid-comparability reference places requirements at several points in a quoting round.

**While drafting.** The package gets a response specification, a mandated format for the suppliers' bids. The reference rates this as the line with the most leverage in the whole package and notes that it is also the one omitted most often. If the part is new or no usage history can be had, the draft says so openly, for example by stating that the part is new, giving the initial order size and noting that annual volume is not yet established. Leaving volume out leads suppliers to assume the worst, whereas that statement is something they can price against.

**When the request goes out.** It carries a due date, the recipient and method for responses, and a named technical contact. It also spells out the consequence of ignoring the format: such a bid will be returned for restatement, and the buyer will not normalise it. Without a consequence, the reference says, a required format is a suggestion.

**During the question period.** Any answer given to one bidder is shared with every bidder, which is fair and stops unnoticed scope drift.

**As bids arrive.** Each one is read into the shared contract `shared/contracts/supplier-bid.md`, whose fields match the mandated bid structure one for one. Anything the supplier left out is recorded in `fields_missing`.

**At restatement.** The restatement request names each missing field. Most suppliers comply with the format immediately, the reference says, as the request is reasonable and the alternative costs them time too.

**Afterwards.** The reference directs the reader on to `bid-comparison.md`.